**Q: Are `anthropic-version` and `anthropic-beta` mandatory when enabling a federation rule on a workspace?**

Both are optional on the Claude API's beta Add Federation Rule Workspace endpoint, `POST /v1/organizations/federation_rules/{federation_rule_id}/workspaces`. The `anthropic-version` header takes a string, and in curl it looks like this:

```bash
-H 'anthropic-version: 2026-10-21'
```

The `anthropic-beta` header takes an array of `AnthropicBeta` values. You can include either header, both, or neither. Authentication is a separate matter and is not optional: the request needs an OAuth access token with the `org:admin` scope, sent as the Bearer value of the `Authorization` header, and an Admin API key won't be accepted in its place.